**Q: How do I stop Claude Code from snapshotting files in my terminal sessions?**

Set `fileCheckpointingEnabled` to `false` in a Claude Code settings file:

```json
{
  "fileCheckpointingEnabled": false
}
```

With that value, an interactive terminal session takes no snapshots of the files Claude edits. The cost is that `/rewind`, the command that restores files from those snapshots, has nothing to restore them from. The default is `true`. This key isn't the right control for the VS Code extension's chat panel or the desktop app's Code tab. For those, use the environment variable `CLAUDE_CODE_DISABLE_FILE_CHECKPOINTING`.